finding-contractors belongs to the Wingspan plugin for Claude, where its job is to find, filter and inspect the contractors that a company pays through Wingspan. That includes showing who still has onboarding paperwork outstanding and which licenses they share. One example of a question that it is meant for is "who do we pay".